**A mockup that looks like the company's own**

Priya is a product manager at a small fitness startup. She needs a landing page mockup by Thursday, and her earlier drafts never matched the brand, so the designer redid each one.

Claude Design fits this job. Available on paid Claude plans (on Team and Enterprise, the admin must also have it turned on), it creates visual work such as landing pages, one-pagers, product mockups and interface prototypes. Each result is an artifact, an output that opens in a window beside the conversation.

Priya can bring in her company's design system so that drafts come back in its brand. She asks, "Design a landing page for our app with a hero section and feature list." When an element sits in the wrong spot, she drags, resizes or aligns it directly on the canvas, on desktop or web.